Receiving a custom tool call from an agent in Claude Managed Agents is not by itself a signal to execute it. The developer's application, which runs custom tools, first needs to learn whether the call is allowed. That information travels with the `agent.custom_tool_use` event the agent emits, and a handler should check it before invoking the tool or preparing a `user.custom_tool_result`. The field to read is `evaluated_permission`.